During an on-call shift, a site reliability engineer finds that an MCP tunnel has started misbehaving. A teammate mentions that somebody was swapping certificates that afternoon, and she wants to see which ones went in and which came out.

Two activity types in Anthropic's Compliance API cover this. `tunnel_certificate_added` records that an inner-TLS CA certificate was added to a tunnel, and `tunnel_certificate_revoked` records that one was revoked from a tunnel. The `activity_types[]` filter accepts an array, so one request covers both:

```
GET /v1/compliance/activities?activity_types[]=tunnel_certificate_added&activity_types[]=tunnel_certificate_revoked
```

Both activities include `certificate_id` and `tunnel_id`, so she can pick out the records for the affected tunnel and follow each certificate by its id. They may also carry `certificate_fingerprint`, which is optional and nullable and therefore cannot be relied on as the matching key.